A municipal recycling service wants a chat agent that tells residents which bin an item goes in and keeps notes on each district's rules. The agent will run on Claude Managed Agents on Amazon Bedrock, and the developer is tired of recreating it by hand for every test round. The Anthropic Terraform provider can describe this setup in code. On Bedrock it offers three resource types, each with its data sources:

* `anthropic_beta_bedrock_agent` for the agent
* `anthropic_beta_bedrock_memory_store` for the store that holds the notes
* `anthropic_beta_bedrock_memory` for a single memory

All three are `beta_` types, so they call a beta API. One argument needs care: on this platform, the provider block's `workspace_id` names an Amazon Bedrock project, so the developer sets it to the project that the recycling agent belongs in.